**`prefix_mismatch_behavior`: moving from `"drop_block"` back to `"error"`**

`prefix_mismatch_behavior`, under `thinking.block_binding` on the Claude API with the beta header `thinking-binding-controls-2026-08-01`, needn't stay at `"drop_block"`. Remove from the history the thinking blocks it drops, and keep the thinking produced since. Provided nothing else has changed, the conversation then passes with the value below. This holds on models with preserved thinking, such as `claude-haiku-5-5`.

```json
{
  "thinking": {
    "type": "adaptive",
    "block_binding": {
      "prefix_mismatch_behavior": "error"
    }
  }
}
```